**Changing one region's key or bucket for Claude on Google Cloud**

When a Google Cloud project needs a different encryption key or storage bucket in one region for Claude on Google Cloud's Agent Platform, the change can be sent without mentioning the other regions, because controls and regions left out of the request keep their current settings. The same call also turns a data control on or off:

```
POST /v1/organizations/providers/google/projects/{project_number}/data_controls
```

In the Claude API's beta Organization API, this operation is called Update Google-Managed Project Data Controls.